Trying out a fix while keeping the hourly cron schedule quiet is possible with scheduled deployments in Claude Managed Agents (beta header `managed-agents-2026-04-01`). The deployment can be put in a state where future scheduled occurrences create no sessions, yet a one-off session can be started with `client.beta.deployments.run(id)` in the Python SDK. Any session that was in progress beforehand continues undisturbed. That state is called paused, and `client.beta.deployments.pause(id)` puts a deployment into it.